**`/terminal-setup` and the ctrl+t shortcut in `/theme`**

`/terminal-setup`, a Claude Code slash command, gained support for four more terminals in version 2.0.74 on December 19, 2025: Kitty, Alacritty, Zed and Warp. That release also gave the `/theme` command a keyboard shortcut, ctrl+t, which toggled syntax highlighting on or off.